Two different starting values, 600 and 3,600 seconds, apply to the token lifetime setting of a federation rule in Workload Identity Federation for the Claude API. An API request that leaves out `token_lifetime_seconds` gets 3,600. The shorter figure is an adjustable prefill, `token_lifetime_seconds=600`, that appears together with the equally adjustable scope `oauth_scope=workspace:developer`. Those two prefilled values come from the Claude Console's Connect workload wizard.